`source` and `directory` are two Claude Skills API fields that change when the `skills-2025-10-02` beta header is removed. An Agent Skill's `source` is the string `"custom"` or `"anthropic"` in the beta; without the header it becomes an object such as `{"type": "custom"}`, and the example catalog value is `"anthropic_example"`. The `directory` field on version objects, which in the beta always equals the Skill `name`, is not present in the current shape.